**Q: I'm new to the ip-legal plugin in Anthropic's claude-for-legal repository. If I run its trademark check, I get told what to do next and not just a list of problems, right?**

Right. The `/ip-legal:clearance` skill, part of the ip-legal (IP Counsel) plugin, instructs Claude to end every trademark clearance output with concrete recommended next steps. Those steps are bucketed by what the triage found. One bucket covers knockout issues, meaning intrinsic bars such as a generic or descriptive mark. Others cover similar marks found in the databases searched, no similar marks found when no database search ran, and similar marks whose senior mark is weak, old, in a different class or abandoned. A final step always applies: a full clearance opinion from registered trademark counsel.